An office manager at an architecture firm looks after the firm's Claude Team plan. A structural engineer from a partner company is joining a project for several months, and the manager wants to bring him into the shared account. His email address belongs to the partner company, not to the architecture firm.

On the Claude Team plan, invitations depend on email domains, the part of an address after the @ sign. Each organization has a set of allowed email domains, and every team member must have an address on one of them to be invited to the account. The rule covers all members.

The manager therefore checks the engineer's address against the organization's allowed domains before inviting him. If the partner company's domain isn't among them, that address can't be invited. The engineer needs an email address on a domain that the organization allows.